Shopify supplies inflow timing to the cash-flow-snapshot skill in Anthropic's small-business plugin. For a commerce business it is often the largest single inflow, and the money does not arrive when the order does. The skill tells Claude to pull orders, payouts and the payout schedule, then model the payout dates instead of the order dates. It warns that using order dates makes a forecast optimistic by exactly the settlement lag, the gap between order and payout, every time.